A local-news digest uses one agent to track city council business and another to summarize agenda pages. Some links handed over open fine; one that the first agent composed itself is refused.

In a Claude Managed Agents (beta) multiagent session, `web_fetch` opens a URL from another agent only if the URL reached that agent through an accepted source, such as user message text or a web search result's address. Claude's own output is not accepted, which explains the refusal. Sending the agenda URL in a user message solves it.

One case deserves care. The result of a direct call to a custom tool, meaning a tool your application runs, is an accepted source unless marked `is_error: true`. That stays true even if Claude wrote the text, as when the tool repeats its input. Keep `allowed_domains` set on `web_fetch` for that reason.